**Q: Syntax for matter-workspace in regulatory-legal?**

In the regulatory-legal plugin of Anthropic's claude-for-legal repository, the command is `/regulatory-legal:matter-workspace`, and its argument hint is:

```
<new | list | switch | close | none> [slug]
```

The first word is the subcommand. The slug is the short name that identifies a matter, meaning one client engagement. The skill's instructions tell Claude to dispatch on the first token of `$ARGUMENTS`, so that first word decides which routine runs. In this example the first token is `switch`, and `zenith-renewal` is the slug:

```
/regulatory-legal:matter-workspace switch zenith-renewal
```

`new`, `switch` and `close` take a slug, while `list` and `none` are written without one.